**Services that execute commands with the caller's identity**

Some cloud services execute commands as whoever calls them. When a session calls through an entry that uses the cloud identity of the self-hosted Agent Proxy for Claude Code (`aws_credentials` or `gcp_access_token`), the call runs as the proxy. Such services therefore have no place in the entry's `allowed_hosts`, regardless of whether `SELF_HOSTED_AGENT_PROXY_BLOCK_DANGEROUS_CLOUD_CALLS`, the variable for best-effort call blocking, has a value. Two hosts in this category are `geminicloudassist.googleapis.com` and `cloudcli.googleapis.com`.